**Cleaning up after a test run**

You finish experimenting with an agent and want the transcript gone. Deleting the session is the step that ends its stay on Anthropic's servers; until then it persists, since sessions are stateful resources. While it exists, the workspace's API keys and the Developer and Admin roles in the Claude Console are its other limits. Claude Managed Agents (beta) calls this record session history and keeps it outside the sandbox by design.